`Medicare_PA_Approval_Letter.pdf` is a sample file provided with the Prior Authorization Review skill, the Claude Code skill for health insurance payer organizations in the anthropics/healthcare repository. It shows a sample format for an approval letter. According to the skill's notification letter template guide, the file is located in `prior-auth-review-skill/assets/`.